**How long after a request does it show up in Claude usage and cost analytics? I'd like a nightly job that gives the same answer if I rerun it.**

Data in the Usage and Cost Analytics API (beta) typically lands within 4 hours, and it can take as long as 24. A range that runs right up to the present may therefore be incomplete.

Every response includes `data_refreshed_at`, the point up to which the data is complete. For stable results, save a `data_refreshed_at` value from an earlier response and set `ending_at` at or before it. Even so, don't treat the output as final for accounting. A month that has already closed can still be revised, so take billed amounts from the invoice.